# How to show citations from Claude's web fetch tool to end users

These steps apply to Messages API requests that use the web fetch tool, which retrieves webpages and PDFs for Claude.

**Step 1: Opt in.** Developers coming from web search, where citations are always on, often expect the same here. For web fetch they are optional and off by default. Enable them in the tool definition so that Claude can cite specific passages from fetched documents:

```json
{
  "type": "web_fetch_20250910",
  "name": "web_fetch",
  "citations": { "enabled": true }
}
```

**Step 2: Collect the citation entries.** Look for a `citations` array on text blocks in the response. For a fetched text document, an entry has the type `char_location` and these fields:

- `document_index` and `document_title` say which document is cited.
- `start_char_index` and `end_char_index` mark the passage's position.
- `cited_text` holds the passage itself.

**Step 3: Find the address.** The URL is in the `web_fetch_tool_result` block, which follows the `server_tool_use` call and carries that call's `id` in `tool_use_id`. Its `content` is a `web_fetch_result` with `url`, `retrieved_at` and a `document` block containing `source`, `title` and `citations`.

**Step 4: Decide on display.** The guidance depends on what you do with the output:

- If API output is shown directly to end users, include citations to the original source.
- If you modify it first, for instance by reprocessing it or merging it with your own material, display citations as appropriate based on consultation with your legal team.